**The `spend_limit_id` path parameter**

`spend_limit_id` is the only path parameter of the Claude API's Delete Spend Limit endpoint, a beta organization endpoint. It is a string that holds the ID of the Spend Limit to delete, and it forms the last segment of the URL in `DELETE /v1/organizations/spend_limits/{spend_limit_id}`. A successful response repeats the same name as a field, where `spend_limit_id` gives the ID of the deleted spend limit.